`fallback_state` is a key inside `request_options:` in the Anthropic Ruby SDK. It carries an `Anthropic::BetaFallbackState` object, which is needed when the SDK retries refused Claude requests through `Anthropic::BetaRefusalFallbackMiddleware` on a provider without server-side fallback support. Create a single state object for a conversation, and pass that same object on each `client.beta.messages` call in it.

```ruby
state = Anthropic::BetaFallbackState.new

first = client.beta.messages.create(
  model: model_id, max_tokens: 16000, messages: turn_one,
  request_options: {fallback_state: state}
)
second = client.beta.messages.create(
  model: model_id, max_tokens: 16000, messages: turn_two,
  request_options: {fallback_state: state}
)
```